**`OTEL_LOG_TOOL_DETAILS=0` in Claude Code**

Setting `OTEL_LOG_TOOL_DETAILS=0` hides the names of your own plugins and skills from Claude Code's OpenTelemetry cost and token metrics:

```
OTEL_LOG_TOOL_DETAILS=0
```

Those names began appearing with Claude Code 2.1.359, released January 5, 2027, which improved the metrics on Bedrock, Vertex AI, Foundry and gateways that you sign in to.